`getItems()` returns only what is on the current page of a list response in the Anthropic PHP SDK. Claude API list methods are paginated, so later results sit on other pages. Its counterpart, the auto-paginating `pagingEachItem()`, covers the current page and every page after it by making additional network requests. The example lists message batches in the beta namespace.

```php
$page = $client->beta->messages->batches->list(limit: 20);

foreach ($page->getItems() as $item) {
    echo $item->id, PHP_EOL; // current page only
}

foreach ($page->pagingEachItem() as $item) {
    echo $item->id, PHP_EOL; // current page and all later pages
}
```